# The mcpdo hello challenge

The `hello` challenge is how a command from the MCP Inspector's mcpdo tool (v2) verifies its background daemon, `mcpdod`. On each connection, and before sending anything, every `mcpdo` command makes the daemon prove that it holds the same token as the command. Authentication therefore runs both ways: the daemon checks the command's bearer token, and the command checks the daemon. A process impersonating the daemon on its socket or pipe receives no credentials.